New users of Markifact's advertising plugin for Claude, and anyone who wants guidance on its workflow, have a component intended for that purpose. It explains how to discover and run marketing operations, how to select connections and accounts, and how to work with files. The Ads by Markifact listing names this onboarding component `getting-started`.